The snow-report bot at a ski resort rejects follow-up questions with an error about thinking blocks, the content blocks that hold Claude's reasoning. Out of ideas, the developer writes to support: "Something about blocks, happened around noon." A cropped screenshot is attached.

A report about a Claude API thinking problem should contain two things. One is the `request-id` header of the response. The other is the whole error message, copied in full. A complete message looks like this, with the real positions in place of `{i}` and `{j}`:

```text
messages.{i}.content.{j}.thinking.signature: Field required
```

The full text matters because several 400 `invalid_request_error` messages about thinking start alike, and some end alike: both a misplaced `cache_control` and a stray `budget_tokens` end in `Extra inputs are not permitted`. Have the bot log the header and the entire message for every failed request.